A software developer, Anil, attaches a note to a design document explaining that Claude drafted the comparison of caching approaches and that he checked it against benchmarks his team ran. His tech lead reads it and asks, "So if this recommendation is wrong, whose call was it?"

The note lists tools and checks, but it is missing the last of the five elements in an AI diligence statement, the acknowledgment of AI's role that accompanies a piece of work. That element is "who is responsible." In it, the author affirms that they stand behind the final output. This accountability piece is what turns a disclosure into a commitment.

One added sentence settles the question for Anil: "I take responsibility for the analysis and the recommendation in this document." His lead now knows both how Claude was involved and that Anil is accountable for the conclusion.